Priya maintains a Claude Code plugin for her company's release engineers. She wants it to appear in the interface as "Deploy Tools", so she typed that as the plugin's identifier, but an identifier can't contain spaces.

The plugin manifest, `.claude-plugin/plugin.json`, separates the two jobs. `name` is the identifier and the only required top-level key. It should be kebab-case, meaning lowercase words joined by hyphens, and Claude Code namespaces every component under it: an agent `reviewer` in this plugin appears as `deploy-tools:reviewer`. The optional `displayName` string is what the UI shows in place of `name`. It may hold spaces and any casing, and it plays no part in namespacing or lookup.

```json
{
  "name": "deploy-tools",
  "displayName": "Deploy Tools"
}
```

When the plugin is installed from a marketplace, a `displayName` on the marketplace entry takes precedence over the manifest's value.